`client.beta.agents.create` and `client.beta.sessions.create` divide the settings of a Claude Managed Agents (beta) multiagent setup in the Python SDK. The first call receives `multiagent`, `model`, `system` and `tools`, which define the agent. The second receives `agent=agent.id` together with `environment_id`, `async_tools` and `budget`. In the example, `agent` and `env` are the already created agent and environment, and the budget amount is in cents.

```python
session = client.beta.sessions.create(
    agent=agent.id, environment_id=env.id, async_tools={"type": "enabled"},
    budget={"type": "limit", "max_list_cost": {"amount": "2500", "currency": "USD"}},
)
```